Internal part codes, niche jargon, and other unusual terms make up a unique vocabulary, and embedding performance on such text can improve when the model is adapted to it. A provider may allow that by continuing to train on your private data, or by specializing a model for a very narrow domain. When developers building with Claude compare embeddings vendors, Anthropic's name for this factor is customization.